**Shared primitives of the Claude Agent SDK and Claude Code**

The Claude Agent SDK and Claude Code have the same underlying primitives, and there are three to know: tools, sub-agents and hooks. In Agent SDK terms, a tool is a capability that the model chooses to call mid-turn. A sub-agent is a worker that the main agent starts on demand, with its own isolated context window, and that returns one answer. A hook is a callback that fires automatically on a lifecycle event, such as a user submitting a prompt or a tool being about to run.